**Q: Do I need to prepare a full catalog of every KPI we track before sitting down with the data-context-extractor skill? That would take me ages.**

A full catalog isn't what it asks for. The Key Metrics question in the data-context-extractor skill (Data Analyst plugin, anthropics/knowledge-work-plugins) is: "What are the 2-3 metrics people ask about most? How is each one calculated?" The detail on those few metrics is what to prepare. Claude is instructed to listen for exact formulas, and the skill's own example is ARR = monthly_revenue × 12. It also listens for the tables and columns that feed each metric, along with time period conventions such as trailing 7 days or calendar month.